**Reviewing a container definition before Claude browses from it**

Read the list of volumes first: anything from the host other than a configured upload or download directory should come out, along with any filesystem that another of Claude's tools can also use. Check the environment next and remove credentials. Finally, confirm that the browser profile is new rather than carried over. A container or VM that passes this review meets the mount, credential, and profile rules for hosting a browser under the Claude SDK browser toolset, available in beta for Python and TypeScript.